**Briefing for administrators: controls on Claude Code mods**

**What changed.** Mods are now available in Claude Code, according to Anthropic's changelog. They are small TypeScript functions that let users alter Claude Code's behavior by running before, after, or instead of its actions.

**How mods are distributed.** A mod ships inside a plugin. For that reason, the plugin controls that an organization already has for Claude Code apply to mods as well.

**The built-in safeguard.** Claude Code includes a built-in mod named `sec-default`. It loads first in these cases:

- on Team plans
- on Enterprise plans
- on any machine with managed settings

Anthropic says that `sec-default` is designed to stop mods that users install from doing risky things. The example it gives is a user-installed mod overriding the permission deny rules.

**The warning.** Mods are not sandboxed. Anthropic's advice is to install them only from sources that are trusted, and it gives this advice without limiting it to any plan.

**Points to check.** An administrator reviewing mods has three questions to answer. The first is what the existing plugin controls allow, since those controls cover mods. The second is whether users are on a Team or Enterprise plan or on machines with managed settings, since those are the conditions under which `sec-default` loads first. The third is which sources the organization trusts, since mods run without a sandbox.